# Worked example: which of a developer's actions reach the Inference hooks endpoint?

Dana writes code in a Claude Enterprise organization. An Owner there has configured Inference hooks, which send governed prompts to the organization's AI security server for an allow or deny verdict. Only an Owner or Primary owner could have done so, since those roles alone hold `organization:manage`.

**Local review.** Dana runs `/code-review` in Claude Code. This is governed, and the server evaluates it.

**Pull request.** Code Review (research preview) reviews her GitHub pull request, and Claude Approvals (beta) evaluates it with a custom classifier that the repository defines. The endpoint receives none of these model calls: not the pull request content, the classifier prompts or the tool calls in the Approvals run. Results are visible to the organization, but transcripts aren't.

**Security finding.** A hosted Claude Security scan (beta) flags an issue. The scan is ungoverned. The session Dana opens to fix the finding is governed, as is the Claude Security plugin in Claude Code.

**A denial.** Later, in Claude Code, the server denies content that Dana pasted several prompts earlier. She runs `/rewind`, selects the prompt where that content first entered, chooses **Restore conversation** when asked, and edits the text that comes back to the input field. `/clear` would have started over.

**Smart report.** Dana's lead creates one. The text typed and files uploaded while creating it are governed. Anthropic's model calls that build the report are not.

**An API script.** Dana also calls Claude through a Claude Platform organization. That API access is out of scope for Inference hooks, and the feature is unavailable on Amazon Bedrock and Google Cloud too.